An engineering manager at a logistics company must decide how to add live video to a dispatcher's desktop app. Half of her team writes C++, and the other half works in C#.

The video-sdk/windows skill in the Zoom plugin for Claude, a partner-built plugin in anthropics/knowledge-work-plugins, describes three UI framework options for the Zoom Video SDK for Windows, which is a C++ library.

- Win32 native uses the SDK directly with the Canvas API, and the skill labels it "best performance".
- WinForms (.NET) uses a C++/CLI wrapper, a layer for native-to-.NET interop, plus the Raw Data Pipe.
- WPF (.NET) uses a C++/CLI wrapper plus BitmapSource conversion.

The same skill names the Raw Data Pipe as the cause of artifacts or tearing, which she can weigh when considering WinForms. All three options are documented in the skill's `examples/dotnet-winforms/README.md`, which also holds a production quality checklist.